`organizationPluginsUrl` and `autoModeEnabled` both entered Claude Desktop's managed configuration in v1.10628.0 (2026-06-02) as MDM (mobile device management) keys, the names used for plist or registry deployment. `organizationPluginsUrl` is a string that gives the organization plugins endpoint. `autoModeEnabled` is a boolean that was introduced with the description "Allow Auto mode". A later release, v20.24353.0 (2027-01-05), listed `autoModeEnabled` among its changed keys.